# How to prepare a Claude Enterprise organization for the seat migration

Use these steps before Anthropic converts your Standard and Premium seats to the single, usage-based Claude Enterprise seat.

1. **Set up role-based access controls (RBAC).** Seat tiers stop governing tool access after the change, and RBAC takes over that job. If certain people should not have Claude Code or Cowork, put those policies in place ahead of the migration.

2. **Reconsider the org-level spend limit.** A limit on usage credits, such as $10,000, survives the migration but then covers all consumption. Consider raising it, particularly if the cap is low. It is your hard ceiling, and every user loses access when it is reached.

3. **Go through the narrower limits.** Open Organization settings → Usage and read the entries under Spend limits by user. Raise any limit that would not cover that person's full usage. Group spend limits remain too and will apply to all usage, so review them in the same sitting. If you set a spend limit for the usage-based seat type, check it as well.

4. **Reconcile your identity provider (IdP) if you use SCIM provisioning.** Confirm that all of your Claude Enterprise users appear in the IdP, which is the source of truth for user accounts once SCIM is enabled. Look for changed email addresses: Claude accounts are associated with emails, and someone whose address has changed in the IdP could lose access.

5. **Complete the SCIM group mapping table.** Go to Organization settings → Organization and access → User provisioning → SCIM directory sync. Make sure the Enable group mapping table lists every group that needs seats under the new consumption model.